# Worked Example: A CI/CD Pipeline That Calls MCP Tools

**Situation.** A team runs a CI/CD pipeline that calls tools on a Model Context Protocol (MCP) server after every merge. The job runs unattended, and the server requires authorization.

**Step 1: Identify the mismatch.** The core MCP authorization pattern assumes a user who grants permission interactively. A pipeline has no human in the loop. Like background services and automated workflows, it must authenticate without a consent flow. This is one of the gaps that the official MCP authorization extensions were written to close.

**Step 2: Pick the extension.** A CI/CD pipeline calling MCP tools is a scenario for which OAuth Client Credentials is the recommended extension. It provides machine-to-machine authentication through the OAuth 2.0 client credentials flow and requires no user interaction. The team would make the same choice for a daemon that accesses the server or for a server-to-server API integration.

**Step 3: Confirm that the client supports it.** The extension is never active by default, so the MCP client inside the pipeline has to support it explicitly.

**Step 4: Negotiate the extension.** OAuth Client Credentials relies on the standard MCP extension negotiation mechanism, in which each side states its support in a different place:

| Side | Where support is stated |
| - | - |
| Client | The `extensions` field of `io.modelcontextprotocol/clientCapabilities`, sent in each request's `_meta` |
| Server | The capabilities returned by `server/discover` |

Because the client's declaration travels in the `_meta` of each request, every tool call that the pipeline makes carries it. The team can call `server/discover` to see what the server advertises.